A language-tutoring app creates dozens of agent conversations every evening, and its developer wants each one isolated in a brand-new container on a rented Linux machine. Her first draft is a loop that she would have to maintain herself: check for new jobs, pick one, start a container.

Claude Managed Agents (beta) already ships that loop in the `ant` CLI. In the self-hosted spawn-script setup, one command on the host starts a poller:

```bash
ant beta:worker poll --on-work ./spawn.sh
```

The poller claims work items and calls `spawn.sh` once for every item it claims. Each call has a single job: launch a fresh sandbox for that one session and forward the session details into it. The developer writes only the script, and the script can launch a sandbox on any platform, whether through `docker run` or another launcher.